**Terraform-managed agent: where does the new model go?**

*We define our Claude Managed Agents agents with the Terraform provider. Can I upgrade the model through the API today and sync the config later?*

You can, but the upgrade lasts only until someone runs `terraform apply`. If the agent's resource still names the old model, that next apply changes the model back.

Make the change in Terraform. Put the new `model` object in the agent's resource, with the new model's ID plus each setting you chose to keep, for example the effort level, fast mode or the inference geo pin. In Claude Managed Agents (beta), an update to a new model replaces the whole `model` value, so a setting that is missing from the object is reset.